**Q: In the Claude Messages API, the text editor code execution error codes are identical to the bash ones, aren't they? I planned to reuse one list.**

They differ in one value. `TextEditorCodeExecutionToolResultErrorCode` has five values:

- `"invalid_tool_input"`
- `"unavailable"`
- `"too_many_requests"`
- `"execution_time_exceeded"`
- `"file_not_found"`

The bash counterpart, `BashCodeExecutionToolResultErrorCode`, shares the first four, but its fifth value is `"output_file_too_large"`. A list copied from the bash type would therefore miss `"file_not_found"`, which belongs to the text editor type, and would include a code that the text editor type doesn't define.